# Review of a cleanup plan for Cowork project threads

A teammate drafted this plan for a Cowork project in Claude Desktop. Their organization deploys the app with its own model provider and has turned on the project coordinator, which is what gives a project threads.

> 1. Treat resolved threads as closed for good.
> 2. Delete them from **Recents**.
> 3. If no notice appears afterward, assume that every file was kept unchanged.

**Comment on step 1.** Resolved is the state that Claude gives a thread when its work is done. You can reopen a resolved thread from its menu, and it opens by itself when there is something new in it.

**Comment on step 2.** This step can lose files. Deleting a thread from anywhere other than its menu in the project, and **Recents** is such a place, also deletes the files that Claude saved outside your folders. The app warns you before it deletes them. Delete from the thread's menu in the project instead, which keeps Claude's files with the project.

**Comment on step 3.** With the menu route, some kept files, such as hidden ones, are renamed in the project, and links to other files are left out. The app tells you after the delete if that happened. The notice can be missing, though: if one of the thread's files is open in another program, the delete can fail after the files were kept, and then no notice appears.

**Revised plan.**

> 1. Close the thread's files in other programs.
> 2. Delete the thread from its menu in the project.
> 3. Read the notice about renamed or left-out files.
> 4. If the delete fails, check the kept files yourself.